**We run an open-source project and want Claude to look at pull requests from forks and at comments from outsiders. Can I wire that up with claude-code-base-action?**

Use `anthropics/claude-code-action` for that instead. Issues, fork pull requests and external comments are untrusted input, and the README of the Claude Code Base Action directs workflows that process such input to `anthropics/claude-code-action`, which is the supported path for those scenarios. That action provides actor permission checks, and in pull request contexts it restores project configuration from the base ref. The Base Action, by contrast, enforces no trust boundaries on its own, and Claude reads project configuration such as `.claude/`, `CLAUDE.md` and `.mcp.json` from the working directory as it finds it.